The Claude for Manufacturing `custom-connector` skill treats a connection's readiness as conditional until the run has evidence for it. Claude is told never to write "works today", "available now" or "nothing needed from IT" unless the run saw it. Otherwise it names each condition still open: whether the licence includes API access, whether the integration user can be granted the scope, whether the deployment is reachable, and whether the export or report exists and who may schedule it. Every proposed field mapping stays "proposed, unverified" until instance evidence exists.